# Forum answer: can I reuse my Claude API key on Claude Platform on AWS?

**Question.** We have called the first-party Claude API for a year, and yesterday we signed up for Claude Platform on AWS. Can our Go service keep its key, and how much code must be rewritten?

**Answer.** The key cannot come along. Your sign-up provisioned a new Anthropic organization tied to your AWS account, and it is separate from every other Anthropic organization your company has. That holds even for a Claude Enterprise organization procured through AWS Marketplace. API keys, workspaces and Claude Console settings do not carry over, so recreate your access and configuration in the new organization.

For credentials you have two options: AWS credentials, or an API key generated in the AWS Console. The Claude Console does not issue keys for this platform.

The rewrite is small. Claude Platform on AWS serves the Claude API at `/v1/{endpoint}`, which leaves your request bodies and response parsing as they are. Three things need editing:

| Item | On Claude Platform on AWS |
| --- | --- |
| Base URL | `aws-external-anthropic.{region}.api.aws` |
| Authentication | AWS credentials or an AWS Console API key |
| Header | `anthropic-workspace-id` on inference and resource requests |

The Anthropic SDK has a separate client for the platform, in beta. In the Go SDK you create it with `anthropicaws.NewClient()`.

Once you are running, expect the differences to cluster in billing and authentication, both of which go through AWS. Everyday API usage behaves as it does on the first-party Claude API, apart from the documented feature limitations. Some platform features differ or are not supported, so compare those limitations with the features your service uses.